A platform engineer named Tomás keeps a spreadsheet of identifiers for his automation, and he has two similar-looking strings with no note saying which one goes into the URL when he adds a network rule. The prefixes settle it. In the beta Claude API endpoint Create Bundle Domain, which adds an allow or block rule to a Claude Tag Bundle, the path parameter `bundle_id` names the Bundle and begins with `capp_`. The rule that comes back, called a Bundle Domain, has a separate `id` that begins with `apr_`.

```
POST /v1/organizations/claude_tag/bundles/capp_011CZkZjLP1cWxj5EtMmdgbq/domains
```

The response repeats the Bundle's identifier beside the new one:

```json
{
  "id": "apr_01SvpyRQK3nN6eH9uhRA7n1q",
  "bundle_id": "capp_011CZkZjLP1cWxj5EtMmdgbq"
}
```

Tomás therefore puts the `capp_` value in the path and files the `apr_` value under the rule itself.